Browsing happens slide by slide, while insertion happens a single time: that is the workflow the Claude marketplace listing gives for a PowerPoint plugin named Slideworks. For every slide, the plugin looks through Slideworks' reference slides and core layouts. Rendering of the deck takes place on the Slideworks master, and the listing's description ends with the words "inserts it once".